Before a release, Henrik, a QA engineer, has to show that an agent does its job correctly and that it has been checked for security as well. He wants organized, structured tests for both purposes.

The Agentforce ADLC plugin in the Claude marketplace includes the `agentforce-test` skill, which writes, runs and analyzes structured test suites for Agentforce agents. Those suites are both functional and security tests. The skill's triggers include a user writing or modifying test spec YAML (`AiEvaluationDefinition`) or running this command:

```
sf agent test create
```

Henrik meets a trigger whether he starts by editing the `AiEvaluationDefinition` YAML or by running `sf agent test create`. Because `agentforce-test` covers writing, running and analysis for both kinds of suite, his functional and security checks sit within one skill.